**Q: I spent ages configuring Modal, BioNeMo, and our custom connectors in the Claude Science desktop app. I'm told everything migrates to Claude on its own. True?**

Mostly not. The majority of organization settings from the standalone Claude Science app don't carry over to Claude Science (beta) in Claude, and the three you named are among them: Modal, NVIDIA BioNeMo NIM, and custom connector settings don't come over. When you set up Claude Science under **Organization settings > Claude Science**, review four areas: plugins, connectors, network access, and memory.

A few things do carry over. The organization's **SSH** setting does where SSH is available, although members connect each machine again. The package mirror carries over to the virtual machine on members' computers, except in HIPAA organizations.